**`edit` is refused inside one memory directory**

An agent running in a self-hosted sandbox under Claude Managed Agents (beta) tries to `edit` a file in `/mnt/memory/user-preferences/` and the tool refuses. A `write` call to the same directory fails the same way. The worker, which is the process on your host that downloads and syncs memory stores, also sends nothing from that directory back to the store at any sync. Both behaviors together are what a store attached with `access: "read_only"` produces. Shell commands are outside that refusal and can modify the local copy.